**`--force` for paused deployments in `ant apply`**

`--force` is the flag that lets `ant apply`, the Anthropic CLI's sync command for Managed Agents files, proceed with a deployment it refused over a pause change. From `ant` 2.18.0, the refusal occurs whenever the deployment was paused or unpaused since its last apply, including a pause made by the server after a failed run. Each time, confirm first that nobody made other changes to the resources. A coding agent adds the flag only on the user's go-ahead.